# Select element in the iOS Simulator pane

**Select element** adds a piece of your app's screen, such as a button or label, to a message so Claude knows which one you mean. It requires Claude Desktop v18.58791.0 or later and lives in Claude Code Desktop's iOS Simulator pane (public beta, macOS).

1. Click **Select element** in the controls under the device. If the pane is too narrow to show it, open the **More actions** menu under the device.
2. Click the element on the device screen, then click **Add to chat** in the card that opens.
3. Click **Select element** a second time to tap and swipe again.